**Q: My understanding is that California is the odd one out on breaks and on reimbursing expenses. Does the employment-legal `policy-drafting` skill treat it that way?**

It does. The skill, part of Anthropic's anthropics/claude-for-legal repository, includes a table of common policy topics that vary by jurisdiction, and California stands apart in two rows.

On meal and rest breaks, the skill calls California the outlier, noting penalty pay, and describes most states' rules as minimal. On expense reimbursement, its summary is "CA requires; most states don't". The table supports the skill's jurisdictional scan, in which Claude checks each state or country where the company has employees for a specific rule on the topic.